**Claude API, beta Vaults: how do I make a new vault, and how do I see the ones that exist?**

Both operations use the same path, `/v1/vaults`, and the HTTP method decides which one runs. A POST request creates a vault, and a GET request lists vaults:

```
POST /v1/vaults
GET /v1/vaults
```

Neither path contains a vault ID, since these two calls act on the collection as a whole. The Claude API reference names them "Create a Vault" and "List Vaults". Both endpoints belong to the beta Vaults API, which is documented among the beta pages of the reference on platform.claude.com.